"Where does my conversation start now?" That was Tomasz's question when he began moving a language-tutoring app from the Claude Agent SDK to Claude Managed Agents (beta). In his old code, each lesson began by opening `async with ClaudeSDKClient(...)` or by calling `query(...)`.

Both of those entry points map to a session in Managed Agents. He creates one, then communicates with it by sending and receiving events. In Python, with `agent` and `environment` created earlier:

```python
session = client.beta.sessions.create(
    agent={"type": "agent", "id": agent.id, "version": agent.version},
    environment_id=environment.id,
)

with client.beta.sessions.events.stream(session.id) as stream:
    client.beta.sessions.events.send(
        session.id,
        events=[{"type": "user.message",
                 "content": [{"type": "text", "text": "Quiz me on Spanish verbs."}]}],
    )
    for event in stream:
        if event.type == "session.status_idle":
            break
```

Session creation is also available as `POST /v1/sessions` over HTTP and as `ant beta:sessions create` in the CLI. The student's request goes in as a `user.message` event, and the replies arrive on the stream.